**Learning about an MCP server before connecting**

A Model Context Protocol (MCP) client that has not yet connected may still need four answers: whether a remote server exists, which endpoint to use, which transports it offers, and which protocol versions it supports. A public, read-only metadata document fetched over HTTP can supply them. That document is an MCP Server Card, and the proposal that chartered it is SEP-2127 (Extensions Track, created 2026-01-21). Because that proposal is Final and preserved as history, it does not reflect changes made after finalization.